Priya runs platform operations for a logistics company whose teams reach Claude three ways: directly, through AWS and through Google Cloud. She keeps a hand-edited spreadsheet of each team's request caps and wants one script to read them instead.

The Claude API's List Workspace Rate Limits endpoint, `GET /v1/organizations/workspaces/{workspace_id}/rate_limits`, part of the beta API reference, works on all three, with a different base URL and authentication method on each:

- At `api.anthropic.com`, the request carries `Authorization: Bearer $ANTHROPIC_API_KEY`.
- On Claude Platform on AWS, the host is `aws-external-anthropic.$AWS_REGION.api.aws` and the request is signed with AWS SigV4.
- On Google Cloud (Anthropic managed), the host is `claude.googleapis.com`, a project prefix precedes the path, and the bearer token comes from `gcloud auth application-default print-access-token`.

By default the response lists only limits that have a workspace-level override. Priya adds `include_inherited=true` to see the values inherited from the organization too.